**I'm new to Claude and was reading about the April 2024 terms. Did they say anything about Anthropic updating its software on its own?**

They did. Among the changes to the Consumer Terms of Service that took effect April 15, 2024, Anthropic clarified its terms about software updates. The clarification included that Anthropic may offer automatic updates to its software, and the stated reason was to ensure that users have access to the latest version. The wording was "may offer," which allowed for automatic updates without promising them in every case. Software updates were one of four key changes in that revision, alongside enhanced clarity, the "Providers" definition, and open source software.